**One agent definition, two places to run it**

A financial-services team may want an agent inside Claude Cowork, or it may want that agent running behind its own workflow engine through the Claude Managed Agents API. Anthropic supports both choices by shipping every named agent as a Cowork plugin and also as a Claude Managed Agent template, with a single source behind the pair. The GitHub repository organized this way is anthropics/financial-services.